List RBAC Group Members is a beta endpoint of the Claude API that returns the members of one RBAC Group. It is called with the GET method on a path that contains the group's ID:

```
GET /v1/organizations/rbac_groups/{rbac_group_id}/members
```

The endpoint belongs to the RBAC Groups API. That API is available to Claude Enterprise organizations only, so an organization of any other kind cannot use this call.